# Worked example: gating a merge on Claude Code Review in bash

A team uses the managed Code Review service on GitHub. Its `Claude Code Review` check run concludes as neutral or skipped, both of which GitHub counts as passing, so the team adds a CI job that fails on Important findings (bugs to fix before merging).

The job first lists check runs on the head commit and takes the `id` of `Claude Code Review`. Only the newest run of that name is listed when there have been several, such as after a **Re-run**.

```bash
gh api repos/OWNER/REPO/commits/<commit-sha>/check-runs --jq '.check_runs[] | {id, name}'
```

With that value in place of `CHECK_RUN_ID`, the title comes before the counts:

```bash
title=$(gh api repos/OWNER/REPO/check-runs/CHECK_RUN_ID --jq .output.title)
case "$title" in
  "Code review not repeated"*) exit 1 ;;
  *"no new changes") exit 0 ;;
esac

important=$(gh api repos/OWNER/REPO/check-runs/CHECK_RUN_ID --jq '
  (.output.text | split("\n") | first
 | scan("^<!-- code-review-severity: (.*) -->$")[0] | fromjson)?
  // error("no severity line") | .normal') || { echo "no verdict"; exit 1; }

[ "$important" -eq 0 ]
```

The first case fails because Code Review kept an earlier result with open Important findings and left out the line of counts. The second passes without reading counts, since no Important finding from the earlier review is open under `Code review skipped — no new changes`; the counts there also leave out open nits and pre-existing findings from earlier reviews.

The trailing `| .normal` reduces the output to the Important count. Without it, the command prints the full object with alphabetical keys, such as `{"nit": 1, "normal": 2, "pre_existing": 0}`. This team chose to fail when no verdict exists.

Unless the check run kept an earlier result, the number includes earlier reviews' findings whose threads remain open, so an unresolved Important thread from a previous review can fail the job.